A coffee roastery built a roast-profile advisor on Claude Opus 5.5 through the Claude API. Each turn, the code sends Claude's earlier reasoning back along with the chat, and the developer wants to know what that reasoning gets measured against before touching the request builder.

The answer is the prefix check. Claude Opus 5.5 is a model with preserved thinking, and every request that returns thinking blocks to such a model is put through this test. For each block, the API compares the block's prefix: the `system` prompt, the `tools`, and all messages that came earlier than the block. Those three things count because the reasoning in the block is about exactly that content. In the roastery's app, the prefix of turn 3's thinking covers the roasting instructions in `system`, the tool definitions, and every message ahead of that block.